Once the setup file for an Enterprise Frontier Safeguards (beta) Case bucket on Amazon S3 is deployed, it asks you to leave the bucket's configuration alone, apart from setting `ReviewExpiryDays`. Anthropic therefore advises against using the bucket's notification settings to learn of new Safety Cases and Safety Notices. Two methods avoid touching it. You can react to writes: an Amazon EventBridge rule matches `PutObject` and `CompleteMultipartUpload` after AWS CloudTrail data events are enabled on `review-cases/` and `review-notices/`. Or you can poll: a scheduled job calls `ListObjectsV2` on those prefixes and flags objects absent from the last run's list.